**Progressive scaffolding within a level: rule R7**

Anthropic's GitHub repository anthropics/k12-teacher-skills contains a skill called `k12-lesson-differentiation`, which adapts an existing lesson into below, at and above proficiency-level versions. For science lessons the skill loads `references/science.md`, whose rule R7 is titled within-level progressive scaffolding. Its principle is that each level's worksheet orders its tasks so that cognitive demand rises as the student works through it.

For below-level students, R7 achieves this by fading embedded scaffolds, meaning supports such as organizers, sentence supports or hint text printed on an individual task. The observation task may carry up to 2 of them and is described as structured. The representation task may carry up to 1 and is described as guided. The CER (claim, evidence, reasoning) task carries 0–1, although a frame placed at the header level of the worksheet is allowed; the rule labels this stage productive struggle. The reflection prompt carries 0 and is independent.

For above-level students, R7 applies a quality test. Every extension must answer the question "what new thinking does this require that the at-level student isn't already doing?" The extension must also include at least one of six kinds of work:

1. engineering application
2. a counter-phenomenon or anomalous case
3. quantification (grades 3+)
4. a forward preview of a Performance Expectation (PE)
5. scientific argumentation
6. a societal or ethical dimension (grades 6–12)

An extension fails the test when it amounts to more of the same investigation, a longer worksheet, or only a swap of notation.